**Signing a memory request with AWS credentials on Amazon Bedrock**

With an AWS access key ID, secret access key, session token and region in shell variables, plus a memory store ID, curl can write a new text document into that store on Amazon Bedrock:

```bash
curl https://bedrock.$AWS_REGION.amazonaws.com/anthropic/v1/memory_stores/$MEMORY_STORE_ID/memories \
    -H 'Content-Type: application/json' \
    -H 'anthropic-version: 2026-10-21' \
    -H 'anthropic-beta: managed-agents-2026-04-01' \
    --aws-sigv4 "aws:amz:$AWS_REGION:bedrock" \
    --user "$AWS_ACCESS_KEY_ID:$AWS_SECRET_ACCESS_KEY" \
    -H "x-amz-security-token: $AWS_SESSION_TOKEN" \
    -d '{
          "content": "content",
          "path": "/P"
        }'
```

The signing scheme is AWS SigV4, set by the string `aws:amz:$AWS_REGION:bedrock`. The body places the text `content` at the path `/P`. This is a call to the Claude API's beta Create a Memory endpoint.